**How solid is the evidence that delegating to cheaper Claude subagents pays off on easy tasks with a few very costly runs?**

It is narrow, so test it yourself before relying on it. Anthropic's result for routine work with a long cost tail comes from an easy slice of the BrowseComp benchmark, and it was measured on earlier models.

The sample has a further limit: it covers only problems that the delegated configuration answered correctly in every run. Problems that the configuration sometimes got wrong are not part of that measurement. If your workload matches this case, measure it first on your own tasks, and record accuracy as well as cost when you compare a Claude orchestrator against a single model.